A backend developer at a travel booking site wants to build his first cloud-hosted agent and would rather be walked through the setup than piece it together alone. Developers can start building with Claude Managed Agents, a suite of composable APIs for building and deploying cloud-hosted agents at scale, from inside Claude Code. The steps Jess Yan gives in "Product development in the agentic era" are to use the latest version of Claude Code and its built-in claude-api skill, then prompt Claude with:

```
start onboarding for managed agents in Claude API
```

Yan, the Managed Agents product manager, says that after the skill is invoked, Claude builds the agent and explains its integration steps along the way. Managed Agents was in beta when she wrote the article.